Working out what data a Model Context Protocol (MCP) request carried once meant reading through the JSON-RPC transport structure around it, because payloads were coupled to the methods that sent them. That extra mental parsing raised cognitive load and got in the way of correct implementation. This clarity problem was one reason for defining payloads as separate named schemas, the change proposed on 2025-08-08 in SEP-1319, which has Final status.